**Q: Claude's citations only work on PDFs, right? My content is raw article text, so I guess I'd have to convert it first.**

No conversion is needed. Citations aren't limited to PDFs, and plain text documents work too. In Python, the document block looks like this:

```python
{
    "type": "document",
    "source": {
        "type": "text",
        "media_type": "text/plain",
        "data": article_text,
    },
    "title": "earth article",
    "citations": { "enabled": True }
}
```

The `source` uses the type `text` and the media type `text/plain`, with your article in `data`. The `title` and `citations` fields are the same two you would add to a PDF block. One difference shows up in the response: plain text yields `CitationCharLocation` objects with character positions instead of page locations.